Skills, commands, and subagents kept outside a Claude Agent SDK agent's working directory can still be loaded. Place them in another directory's `.claude/skills/`, `.claude/commands/`, and `.claude/agents/` folders, keep `"project"` among the setting sources (`setting_sources` in Python, `settingSources` in TypeScript), and pass that directory through the `additionalDirectories` or `add_dirs` option. The SDK forwards each such directory to Claude Code as the `--add-dir` flag.